Asking for a rationale is what turns a brief ticket-classification prompt into a structured one in a sample from Anthropic. After the request "Please include a rationale for the classification," the rewritten prompt opens with a specialist role, places `{{CATEGORY_LIST}}` inside `<category_list>` tags and `{{TICKET_CONTENT}}` inside `<ticket_content>` tags, and gives these steps:

```
– Carefully read and analyze the ticket content.
– Consider how the content relates to each of the available categories.
– Choose the most appropriate category for the ticket.
– Provide a detailed explanation of your reasoning process.
```

This before-and-after sample is shown on Anthropic's AI agents solutions page.